A catering firm chose to have its gateway decrypt everything, including the link between Claude and its menu-costing tools. The gateway's default profile rejects protocol upgrades and removes custom headers whose names start with `X-`.

Both defaults conflict with an MCP tunnel in Claude Enterprise. The tunnel client connects over WebSocket to `elm.relay.anthropic.com` and `maple.relay.anthropic.com`. When a forward proxy inspects all connections, it must do two things for those hostnames at the HTTP level:

- Allow the WebSocket upgrade over HTTP/1.1.
- Pass the `Authorization` and `X-Relay-*` headers unchanged.

The developer asks for a profile with those settings on the two hostnames, plus binary messages of up to 128 KiB forwarded without added delay, along with pings and pongs. A proxy that inspects everything can read both the connect and setup tokens and send its own requests to the firm's MCP servers.